Re-enabling a customer-managed key (CMEK) that was revoked or disabled is the fix for a Claude Platform workspace that has lost use of it, but it has two limits. Requests that failed in the meantime aren't retried. Retention periods also keep running while the key isn't working. A CMEK is a key in your own key management service that encrypts workspace data, available through Enterprise Frontier Safeguards (beta) or Enterprise Data Controls.